**Q: In the Claude apps gateway, I changed the banner text for one group and its background color vanished. Doesn't a group policy inherit from the catch-all?**

It inherits by top-level key. The gateway fills in keys a role policy's `desktop` block doesn't set from the `match: {}` catch-all policy's `desktop` block, as it does for `cli` blocks. When the role policy sets a key, its value generally wins, and an array or nested object is replaced whole. Setting `banner.text` in the role policy therefore drops the base's `banner.backgroundColor`, so repeat the fields you want to keep.

There are exceptions. For `disabledBuiltinTools` and `builtinToolPolicy`, the gateway keeps the base's restriction, and under `policy_mode: layered` the `managedMcpServers` key follows its own merge rule.